Creating a Claude API client in the Anthropic SDK for Java involves two names that live in different packages. The variable holding the client is declared with a type from `com.anthropic.client`, while the class that supplies `fromEnv()` sits one level deeper, in `com.anthropic.client.okhttp`. Those names are `AnthropicClient` and `AnthropicOkHttpClient`:

```java
import com.anthropic.client.AnthropicClient;
import com.anthropic.client.okhttp.AnthropicOkHttpClient;

// Configures using the `ANTHROPIC_API_KEY` environment variable
AnthropicClient client = AnthropicOkHttpClient.fromEnv();
```